A wedding florist's ordering assistant talks to two outside tool servers, one for supplier stock and one for delivery slots. Their logins were stored separately, and the developer is about to merge them into one store, assuming that a run can receive only a single set.

Merging is unnecessary in Claude Managed Agents. A vault holds credentials for the URLs of the MCP servers that an agent declared in `mcp_servers`, and the `vault_ids` parameter of `client.beta.sessions.create` in the Python SDK (beta namespace) is a list. One vault is passed as `vault_ids=[vault.id]`, with the brackets, and several vaults go into the same list:

```python
session = client.beta.sessions.create(
    agent=agent.id,
    environment_id=environment.id,
    async_tools={"type": "enabled"},
    vault_ids=[supplier_vault.id, delivery_vault.id],
)
```

In this call, `agent` already names both servers without any auth, and `supplier_vault` and `delivery_vault` are vaults created earlier for those server URLs.